"The signed token already says who we are, so why name the app twice?" asks a developer of a chat-moderation service for online games, trimming fields from his requests to `auth.claude.com`.

In Claude Platform OAuth (beta; parameters can change), the client ID stays. Every `POST` to the pushed authorization request (PAR), token, and revocation endpoints carries three values in its body:

```
client_id=<your OAuth app's client ID>
client_assertion_type=urn:ietf:params:oauth:client-assertion-type:jwt-bearer
client_assertion=<JWT from your identity provider>
```

The client assertion is the JWT that authenticates the app, and `client_id` is required even alongside it. One alternative exists: a confidential client can send `client_secret` in the request body in place of `client_assertion_type` and `client_assertion`. That swap replaces only those two parameters, so `client_id` is still sent.